**Blocking inline shell in Claude Code skills so developers can't undo it**

An organization that wants inline shell commands in skills and custom commands switched off can place the rule in managed settings, the ones it deploys. Once the value there is `true`, a `false` in a user, project, or local file has no effect. Those files accept the key too, so individuals can also set it for themselves. Bundled skills and skills delivered through managed settings stay exempt. The Claude Code key is `disableSkillShellExecution`.

```json
{
  "disableSkillShellExecution": true
}
```